An IT administrator at a university wants a script that checks the account-wide setting for the campus Cisco and Polycom rooms in Zoom. A later version should also change that setting.

Zoom splits this work across three classic OAuth scopes, which are named permissions that an app requests. The Zoom plugin for Claude lists them in its oauth skill's classic scopes reference:

- `crc_account:read:admin` is associated with Get Cisco/Polycom Room Account Setting.
- `crc_account:write:admin` is associated with Update Cisco/Polycom Room Account Setting.
- `crc_account:master` covers both Get and Update for all sub accounts.

The first script only reads, so it needs `crc_account:read:admin`. The version that also changes the setting adds `crc_account:write:admin`, whose list holds only the Update call. The `master` scope fits an app that works on sub accounts.